**While the budget has runs paused, which events should my state machine expect, and does interrupting change anything?**

For dynamic workflow runs in Claude Managed Agents (beta), a pause doesn't always close with a resume. A run that ends while paused gets `workflow_run.status_ended` with no `status_running` before it, so let that event close the pause as well as the run. Pausing might not stop the run's lifetime (24 hours by default) from passing, which means a run left paused can end with `timeout_error`.

A `user.interrupt` sent during a budget pause ends no run. Because the runs are already paused, no second `workflow_run.status_idle` follows, so don't wait for one as acknowledgement.